# Decision guide: test an MCP server in the inspector or through an application?

A developer who has written an MCP server with the Python MCP SDK can check it in two ways. One is to wire the server up to Claude or another application. The other is to use the MCP Inspector, a browser-based debugging and testing interface that is built into the SDK and works in real time without a full application.

**You want to know whether basic functionality works.** Choose the inspector. It removes the need to connect the server to Claude or to any other application for that kind of check, which keeps development faster and more focused.

**You want to check that one tool's effect is visible to another tool.** The inspector covers this case too, because operations can be chained. Suppose the server has a tool named `edit_document` that replaces text and a tool named `read_doc_contents` that returns a document. You can run the edit and then run the read tool straight afterward to confirm that the change was applied correctly.

**You have not built the application yet.** The inspector does not depend on one, so you can start testing the server now.

**Your server is growing.** The more complex an MCP server becomes, the more essential the inspector is for trying its functionality directly.

To begin, activate the project's Python environment and run `mcp dev mcp_server.py`, substituting your own server file. That command now starts version 2 of the inspector, which needs Node.js 22.19 or later.